**Google Drive and GitHub integration activity types**

`claude_gdrive_integration_created`, `claude_gdrive_integration_deleted` and `claude_gdrive_integration_updated` are Compliance API activity types for an organization's Google Drive integration with Claude. `claude_github_integration_created`, `claude_github_integration_deleted` and `claude_github_integration_updated` are the equivalents for GitHub. In both sets, created means the integration was enabled for the organization, deleted means it was disabled for the organization, and updated means its configuration changed.

```
GET /v1/compliance/activities?activity_types[]=claude_github_integration_created
```